A startup sells a tool that turns sales call notes into a slide deck and a Word proposal. Its developer has begun writing his own instructions for producing those file types and suspects the work has already been done.

Claude Managed Agents offers pre-built Anthropic skills for common document tasks: PowerPoint, Excel, Word and PDF. A skill is a reusable resource of workflows and best practices that the agent uses automatically when relevant. To reference a pre-built one, add an entry to the agent's `skills` array with `type` set to `"anthropic"` and `skill_id` set to the skill's name, such as `"xlsx"`, `"docx"`, `"pptx"` or `"pdf"`.

In Python, through the beta agents interface:

```python
agent = client.beta.agents.create(
    name="Proposal Agent",
    model="claude-opus-5-6",
    system="You turn sales notes into decks and proposals.",
    skills=[
        {"type": "anthropic", "skill_id": "pptx"},
        {"type": "anthropic", "skill_id": "docx"},
    ]
)
```